**Q: What does BrowseComp measure, and how much did dynamic filtering help Claude on it?**

A: BrowseComp tests whether an agent can navigate many websites to find one specific piece of information that is deliberately hard to find online. Anthropic used it to evaluate dynamic filtering, in which Claude writes and executes code to filter web search results before they reach the context window. In results published February 17, 2026, with no other tools enabled, dynamic filtering raised BrowseComp accuracy for Claude Sonnet 4.6 from 33.3% to 46.6%. For Claude Opus 4.6, accuracy went from 45.3% to 61.6%.